A year of close work between Amazon and Anthropic teams came before Anthropic's announcement that Claude models are helping power Alexa+. One team in that effort, by Anthropic's account, helped Alexa+ "get the full benefits of Claude's capabilities." The person who led it was Anthropic's Chief Product Officer, Mike Krieger.